**Q: Can my MCP client pack several JSON-RPC calls into one POST over Streamable HTTP? And how does it POST a response back to the server?**

Neither is allowed in revision 2026-07-28 of the Model Context Protocol (MCP). Every JSON-RPC message the client sends MUST be a new HTTP POST to the MCP endpoint, the single HTTP path the server exposes. The body of that POST MUST be a single JSON-RPC request or notification, so three `tools/call` requests take three POSTs.

The client also MUST NOT send JSON-RPC responses. In this revision the server doesn't send its own JSON-RPC requests. When it needs sampling, elicitation or roots, it embeds input requests in a result, and the client retries the original request with the matching `inputResponses`.